`anthropic_service_account`, the Anthropic Terraform provider's service account resource, can't keep its `name` through a forced replacement if it has `create_before_destroy`. With that setting, Terraform creates the new account while the old one is still unarchived. Two service accounts that aren't archived can't share a name, so the creation fails. The fix is to give the new account a different `name` in the same apply that replaces the old one.